**`ProgressNotificationParams` fields**

`ProgressNotificationParams` is the params type of the `notifications/progress` notification in the Model Context Protocol (MCP) specification, version 2026-07-28. Two of its fields are required: `progressToken`, of type `ProgressToken`, and `progress`, a number. Three are optional: `total`, a number; `message`, a string; and `_meta`, a `NotificationMetaObject`.

```ts
interface ProgressNotificationParams {
  _meta?: NotificationMetaObject;
  progressToken: ProgressToken;
  progress: number;
  total?: number;
  message?: string;
}
```